# Review drill: sets of 4, 6 and 17 in the Claude Messages API

Some types in the Claude Messages API are lists of named alternatives. Each exercise gives a count and a description; recall the members before reading the answer.

**Exercise 1: four members.** Name the type that sets how the model should use the provided tools, and list its alternatives.

*Answer:* The type is `ToolChoice`. For no tool use at all, the alternative is `ToolChoiceNone`. For one specific tool it is `ToolChoiceTool`, for any available tool it is `ToolChoiceAny`, and for leaving the decision to the model it is `ToolChoiceAuto`.

**Exercise 2: six members.** Name the type whose values identify request fields and organization settings that Threads do not support.

*Answer:* `ThreadUnsupportedFeatureName` is that type. Its values are `"thinking"`, `"inference_hooks"`, `"hipaa"`, `"fallbacks"`, `"context_management"` and `"cache_control"`.

**Exercise 3: seventeen members.** List the variants of `ComputerToolUseBlock`, the union of tool-use blocks for the computer toolset.

*Answer:* In alphabetical order the variants are CursorPosition, DoubleClick, HoldKey, Key, LeftClick, LeftClickDrag, LeftMouseDown, LeftMouseUp, MiddleClick, MouseMove, RightClick, Screenshot, Scroll, TripleClick, Type, Wait and Zoom. Full type names follow the pattern of `ComputerKeyToolUseBlock`, so Zoom is `ComputerZoomToolUseBlock` and LeftClickDrag is `ComputerLeftClickDragToolUseBlock`.